**`types/` and `types/beta/` as import sources in the Anthropic Python SDK**

The `types/` and `types/beta/` packages of Anthropic's Python SDK re-export almost every generated model and param. The repository's CLAUDE.md contributor guide therefore tells contributors to check whether a parent package already re-exports the names before writing several deep imports, and to import them together if it does:

```python
from ...types.beta import BetaMessage, BetaStopReason
```

A deep import is reserved for two cases: a name the parent doesn't export, such as `ParsedBetaMessage`, or a situation where importing the parent would create a cycle.